The owner of a photography studio pays some assistants through her accounting software and others through an online payment account, and she wonders which records get looked at when contractor forms are prepared. The first step of the year-end 1099 example in the tax-season-organizer skill, from Anthropic's Small Business plugin, shows the collection stage on sample data.

From QuickBooks, for Jan 1 – Dec 31, 2024, the example pulls four columns: vendor, total paid, whether the vendor is 1099 eligible, and whether an EIN/SSN (a taxpayer identification number) is on file. From PayPal it pulls goods & services payments sent in 2024, listing each recipient, the total sent and notes. Stripe appears too, marked "not connected — skipped." The example carries on with the two connected sources and records the unconnected one as skipped.